**`allowed_tools` and `permission_mode` (Claude Agent SDK, Python)**

`allowed_tools`, a field of `ClaudeAgentOptions`, is an allow-rule that makes a tool available to the agent, according to the Claude Cookbook's guide to migrating from the OpenAI Agents SDK (March 9, 2026). Whether the agent can call that tool without user approval depends on `permission_mode`. Read-only custom tools run freely by default. Tools that write files or run shell commands prompt unless `permission_mode="acceptEdits"` or `permission_mode="bypassPermissions"` is set.